**At what point in a customer's lifecycle should I create their Claude API user profile? And how do I know I'm finished?**

The user profile has to exist before the first request that you send with its ID. Onboarding is a common place to create it, because the ID is then ready when the end customer's first request goes out. Call `POST /v1/user_profiles` once for that end customer and store the `uprof_` ID from the response.

Two steps remain after creation. Send the ID on every request you make for that end customer, and then verify that their requests actually carry it. That check is part of the setup, so don't treat the integration as done once the code is written.